Reviewing how a PowerPoint deck's storyline runs, and then drafting additional slides for it, is something Claude can do in the user's open presentation. The drafting is done with Darwin, and both tasks are offered by the auxi plugin, which appears in the Claude marketplace and connects to PowerPoint by means of the auxi add-in.